**Q: I asked Claude Fable 5 for a small bug fix at high effort and got cleanup and new helpers too. How do I stop that?**

Unrequested tidying and refactoring can happen with Claude Fable 5 at higher effort (the intelligence, latency, and cost setting). Limit the scope in your prompt:

```text
Don't add features, refactor, or introduce abstractions beyond what the task requires. A bug fix doesn't need surrounding cleanup and a one-shot operation usually doesn't need a helper. Don't design for hypothetical future requirements: do the simplest thing that works well.
```

The same prompt can go further. Rule out error handling for scenarios that cannot happen, restrict validation to system boundaries such as user input and external APIs, and forbid feature flags or backwards-compatibility shims where changing the code directly would do.